**Sending the same long manual with every question**

A bicycle manufacturer's support bot includes the full repair manual in each request to Claude. Kwame, who maintains the bot in Python, notices that most of every prompt is identical and asks whether the API has anything for repeated prompt content.

Prompt caching is the feature to look into. The Anthropic Python SDK added it as a beta in version 0.34.0, released on 2024-08-14.

The bot streams its replies to customers, so a second addition in the same release matters to him: version 0.34.0 also added streaming helpers for prompt caching. Kwame's deployment is pinned at 0.33.0 (2024-08-09), one release earlier, and has neither addition. He needs at least 0.34.0, keeping in mind that the feature carried beta status in that release.